Dynamic filtering and `max_uses` interact in two particular ways in the Claude Messages API. Dynamic filtering (`web_fetch_20260209` or later, with Claude 4.6 and later models and Claude Mythos Preview) lets Claude call web fetch from code running on the code execution tool, and `max_uses` caps the web fetches in a turn. First, when code-driven fetch calls exceed the cap, the code execution run ends with an error. Second, when a turn spans several requests, fetches that Claude ran from code execution in the earlier requests are left out of the count, while direct fetches from those requests are included.